A quality engineer sees a wrong final number after a teammate edits an instruction, and can't tell which part of the system caused it. Kepler's testing practice is designed to answer that question. Anthropic's April 30, 2026 article says the financial AI startup tests every prompt change, model upgrade and context modification against thousands of cases before going to production. Its automated evaluation pipelines compare Claude's output with known-correct answers at every stage, checking both the structured plan and the final computed result. When a test fails, the team can trace the issue to one of three places: Claude's reasoning, the context provided, or the downstream execution. The Kepler team's warning is that in finance a silent regression is how you lose a client permanently.